A misconfigured proxy kept a travel company's key server offline through a weekend. Dmitri has repaired it, yet his logs show Anthropic is no longer coming to fetch the keys.

He should check the federation issuer, the Claude API (beta) record of the OIDC provider trusted for workload identity federation. If its `jwks_polling_disabled_at` field holds a date-time, Anthropic's JWKS poller, which fetches the issuer's JSON Web Key Set, has paused polling for this issuer after repeated fetch failures.

With the upstream JWKS endpoint fixed, he re-enables polling by sending this through the issuer update endpoint (POST):

```json
{
  "jwks_polling_disabled": false
}
```

There is one caveat. If the issuer backs a rule with any scope other than `workspace:developer` or `workspace:inference`, Dmitri may need a Console session to make this change.